Sam's Model Context Protocol (MCP) client tells a server where to work, and he would like to point it at a hosted repository by its web address. He has typed an `https://` link for one location and a plain `/home/user/projects/myproject` path for another.

Neither value meets the rule. In MCP protocol version 2026-07-28, the `uri` of a `Root` (a directory or file the server can operate on) must start with `file://`. The local path needs that prefix:

```json
{
  "uri": "file:///home/user/projects/myproject",
  "name": "My Project"
}
```

The web address cannot be a root in this version. The restriction may be relaxed in future protocol versions to allow other URI schemes. Roots are also deprecated as of 2026-07-28, remaining in the specification for at least twelve months.